A sales operations analyst needs a customer contract signed but has no copy on his laptop. He has a link to it and remembers that it was finalized yesterday. He asks whether he must download the file first.

The /signature-request skill in Anthropic's Legal Productivity Plugin accepts the document in three ways in its first step. One is a file upload, as PDF or DOCX. Another is a URL linking to a document in cloud storage or a CLM, a contract lifecycle management system; the skill writes these as the placeholders `~~cloud storage` and `~~CLM` and points to CONNECTORS.md for unfamiliar placeholders and for checking which tools are connected. The third is a plain-language reference, for which the skill's own example is "The Acme Corp MSA we finalized yesterday". The analyst can supply his link or describe the contract in words.